**Allowed network hosts**, the Claude for Government list of hostnames that tools may reach, has two kinds of entry that Claude Desktop ignores. One is a name with no dot, such as `intranet`. The other is a wildcard for a top-level domain, such as `*.gov`. List each full domain name and its subdomains instead:

```
example.gov
*.example.gov
```